**Content mode is on and I call `messages.create(stream=True)`. Token counts show up, but Claude's reply is missing from the span. Bug?**

That is expected behavior. In the Claude Python SDK's OpenTelemetry tracing, which is in beta, `messages.create(stream=True)` yields raw events, so its span carries usage and the stop reason but no output content. For a streamed request, only `messages.stream()` records `gen_ai.output.messages`, because that helper accumulates the final message. Keep content mode, the setting that adds message content to spans, and switch helpers:

```python
content_client = anthropic.Anthropic(open_telemetry={"traces": {"content_mode": "content"}})
with content_client.messages.stream(
    model="claude-sonnet-5-5",
    max_tokens=2000,
    messages=[{"role": "user", "content": "Write a haiku about distributed tracing."}],
) as stream:
    for text in stream.text_stream:
        print(text, end="", flush=True)
```

Exported content falls under your backend's retention policy, not Anthropic's.